# Worked example: a long afternoon in a GitLab repository

Priya is a member of a Team plan and runs Claude Code 2.1.236 (August 19, 2026) on a Linux laptop. Her repository has a GitLab remote, and her glab CLI is authenticated.

**Seeing the merge request.** Those two conditions are what the GitLab merge request badge requires. Added in 2.1.234 (August 17, 2026), the badge appears in the footer and the statusline in the form MR !N. Hers reads MR !42 in the draft state, and the other states it can show are pending and green.

**Leaving a goal running.** She sets a goal with `/goal`, and the session goes idle while the goal is parked behind a long background build. She leaves for a meeting. Version 2.1.236 made such a session check in automatically after 30 minutes, then 1 hour, then 2 hours, so it does not sit waiting for her return.

**Coordinating a second session.** Another Claude Code session on the same laptop is updating tests. Priya has her first session contact it through `SendMessage`, the cross-session messaging tool, with `notify_when_idle`. That option came in 2.1.236 for macOS and Linux. The second session sends exactly one notice when it next becomes idle. Nothing polls, and the notice comes only because she opted in.

**Checking spend.** Finally she runs `/usage`. As of 2.1.236, Team and Enterprise members see the usage-credits spend row there. Her capped row reads 0%, which is how it appears before anything is spent.